An uploaded file cannot be changed by the agent that it is shared with in Claude Managed Agents (beta). Reading is allowed, while modifying the original upload is not. The reason lies in how mounting works: what appears in the session's sandbox is a copy of the file, and that copy is read-only. A developer who mounts a configuration file or a dataset therefore gives the agent its contents without giving it write access to the upload.